Priya's bot will run on a headless Linux server and must feed its own sound and pictures into a session. The Zoom Video SDK for Linux offers virtual devices for this, as the Zoom plugin's API reference lists them. Injection means supplying media from code.

`IZoomVideoSDKVirtualAudioMic` is the virtual microphone for audio injection, and `IZoomVideoSDKVirtualAudioSpeaker` is the virtual speaker for headless use. `IZoomVideoSDKVideoSource` is the video source for injection and `IZoomVideoSDKShareSource` the share source for injection. Preprocessing uses `IZoomVideoSDKVideoSourcePreProcessor` for video and `IZoomVideoSDKSharePreprocessor` for share.

Four of these appear as fields of the `ZoomVideoSDKSessionContext` structure:

```cpp
IZoomVideoSDKVideoSource* externalVideoSource;
IZoomVideoSDKVirtualAudioMic* virtualAudioMic;
IZoomVideoSDKVirtualAudioSpeaker* virtualAudioSpeaker;
IZoomVideoSDKVideoSourcePreProcessor* preProcessor;
```

Priya's virtual microphone belongs in `virtualAudioMic`, her virtual speaker in `virtualAudioSpeaker`, and her video source in `externalVideoSource`.